**Which slash goes in the link to my reference file?**

*I'm building an Agent Skill on a Windows laptop and typed the location as `reference\guide.md`. Keep it or change it?*

Change it to `reference/guide.md`. File paths in an Agent Skill should always use forward slashes, and working on Windows is no exception. The reason is portability: Unix-style paths function on every platform, while Windows-style backslash paths trigger errors on Unix systems.

| Use | Avoid |
|---|---|
| `reference/guide.md` | `reference\guide.md` |
| `scripts/helper.py` | `scripts\helper.py` |

The rule covers every path in the Skill, so apply it to script locations as well as to markdown reference files.